**Copying a credit token out of a log**

A developer reproducing a refusal by hand might paste the credit token from a log line that clips long values. The retry then carries only part of the token, and Claude Platform rejects it. Any modification has the same effect as truncation. In fallback credit (beta, `fallback-credit-2026-07-01`), the token is what a refusal hands over for a retry on another model, and it must be sent exactly as it was received; omitting it and retrying is the other option. The rejection is a 400 `invalid_request_error`:

```text
fallback_credit_token: invalid or malformed
```